Months after proving to Anthropic that it administers its AWS account, a bike-sharing startup sets up Claude Platform on AWS in that account for a new log summarizer. Until now it had used only Amazon Bedrock, and the developer wonders whether another kind of link is needed.

It isn't. A linked AWS account, which lets approved Anthropic programs apply in that account, covers both Amazon Bedrock and Claude Platform on AWS. Because the new platform came after the link, the step is a refresh, which verifies the account again and links its new Claude Platform organization to the startup's.

In the Verification Portal, open the account on the **Linked accounts** page and click **Refresh**. An AWS account has the button only if it was linked with the "Link a cloud account" steps. You can't undo that organization link yourself, so check for reasons to wait first, as before any link.